Whatever you put in a request body, and whatever comes back in a response body, might end up readable in your logs when the Anthropic TypeScript SDK runs at its most verbose level. That level logs HTTP traffic with headers and most bodies, and it redacts some headers related to authentication, among them `x-api-key` and `authorization`. It is turned on like this:

```typescript
const client = new Anthropic({ logLevel: "debug" });
```

Treat the output as a debugging aid only, because its content and format may differ from one release to the next.